The Claude for Manufacturing scheduling document marks one point as unverified: whether a scheduled, unattended session can publish at all. No scheduled run has been observed publishing or updating an artifact. For that reason, what the Anthropic plugin calls the pulse checks for the publish tools on every run. When they are absent, it falls back to the page in the conversation and says the dashboard was not updated. A skill never claims that a scheduled run published anything; only that run's own tool results can say so.